**Where the Linear key and `api.linear.app` go in Claude Tag**

Two values define the connection between Claude Tag and Linear: the API key generated in Linear and the host `api.linear.app`. An admin has to supply the key, while the host comes preset. In the Linear connect form, the key belongs in the field named "Claude's API key", and the preset host sits in the field named "Allowed websites".